Consider a tool that can attach a fixed HTTP header but has no support for AWS request signing. It can still send Messages API requests to Claude on the `bedrock-mantle` endpoint, because Claude in Amazon Bedrock accepts an unsigned request that carries a token. Treat this as the exception: AWS's guidance is to sign with temporary AWS credentials wherever you can, which makes the token the least preferred path. The credential is a bearer token, which AWS calls an Amazon Bedrock API key.